**We feed Claude for Manufacturing from scheduled exports, and honestly one of them dies now and then without anyone noticing. Does the inspection-to-capa skill guard against that?**

It has a rule for exactly this. The `inspection-to-capa` skill in Anthropic's Claude for Manufacturing plugin tells Claude to check the freshness of every export before correlating on it, and to state the coverage window of each source in the evidence appendix. The skill's reasoning is that a scheduled export that silently stopped produces a timeline with a hole in it, and "the hole looks like an absence of evidence rather than an absence of data." Listing each coverage window lets a reader tell a period when nothing was recorded from a period that the export never delivered.